**Remembering data between sessions in a Claude Code mod**

*I'm building a little mod that counts how often I run its command, and I'd love the count to still be there tomorrow. Do I have to manage my own file for that?*

You don't need to. The mods API, which each hook receives as its first argument `$`, includes `$.store`, a JSON key-value store. It is your plugin's own store, and it's kept between local sessions on the same machine. A counter saved in one local session can therefore be picked up in a later local session on that computer. Note the scope of that persistence: it covers local sessions on one machine.